A technical writer named Tomás packaged his style-check instructions for Claude Code. The package appears in the `/plugin` **Installed** tab, but the commands he expected from its skills are absent. He had put everything, including `skills/`, inside the hidden folder next to the manifest because it looked tidy.

When a Claude Code plugin loads but its skills are missing, there are two causes to check. Either the `skills/` directory sits inside `.claude-plugin/`, or a `skills` entry in the manifest (`plugin.json`, the file that names the plugin) points at a file.

Tomás fixes it in three steps. He moves `skills/` up to the plugin root, the plugin's own directory, so it sits beside `.claude-plugin/`. He makes each `skills` entry in the manifest point at a directory that contains `SKILL.md`. Then he runs `/reload-plugins` in the session so Claude Code applies the edits.